**Why an `allow` result becomes a deny in a non-interactive Claude Code run**

A non-interactive run may deny an MCP tool call even though the tool handling its permission prompts answered `allow`. On Claude Code v2.1.199 or later, this happens when the MCP tool being called is marked as requiring user interaction. Claude Code turns the approval into a deny, because tools with that marking are outside what an automated prompt handler may approve. The rule applies to whichever MCP tool was passed to the `--permission-prompt-tool` flag, for example `mcp__permissions__approve`.